**Worried about one thing before adopting tool search: my trickier tools include sample inputs. After Claude discovers such a tool, does it see the samples or just the schema?**

It sees both. Those samples are tool use examples, which go in a tool's `input_examples` field, and they work with the Claude API's tool search tool. A tool marked `defer_loading: true` loads only when Claude finds it through search. At that moment the API expands the tool's `input_examples` along with its definition.

You can therefore leave the examples on the deferred tool's definition in the `tools` array, which you send in full on every request. Your code doesn't perform the expansion; the API handles it.